**I lead a team, and human review of agent-written code is my main concern as we grow. How does Anthropic's 2026 Agentic Coding Trends Report suggest oversight can keep up?**

It points to AI-automated review systems. The second of the four 2026 priorities in Anthropic's 2026 Agentic Coding Trends Report is scaling human-agent oversight through such systems, which focus human attention where it matters most. People stay involved under this approach: the job of the automated review is to direct their attention to the places that most need it. The report lists this among the areas demanding immediate attention from organizations planning their 2026 priorities.